`deny_reads_outside_repo` is the PreToolUse hook in the Claude Cookbook scheduled repository reviewer (Python Claude Agent SDK). It sees every `Read`, `Grep` and `Glob` call and denies any whose `file_path` or `path` resolves outside the repository. Symlinks are resolved, so an in-repository link that lands outside is denied. It also rejects `Glob` patterns that start with `/` or `~`, carry a `..` segment, or contain `{`. In this excerpt, `denial` builds the hook's deny response.

```python
raw = tool_input.get("file_path") or tool_input.get("path")
if raw:
    candidate = Path(raw).expanduser()
    if not candidate.is_absolute():
        candidate = repo / candidate
    candidate = candidate.resolve()
    if not candidate.is_relative_to(repo):
        return denial(f"path outside the repository under review: {candidate}")
```